**Keep the original image for magnified crops**

Detail that was reduced when an image was downscaled for Claude still exists in the full-resolution file, and a crop taken from that file uses all of its pixels. For this reason, a magnifying tool should translate Claude's requested coordinates to the original, cut the region out of it, and enlarge the result as far as the image budget (the model's edge and visual token limits) permits before sending it back. The Claude Cookbook zoom tool follows exactly this sequence for every request.